**Q: If I write my own skills for Claude, scripts included, I assume I have to run a server somewhere to execute them. Correct?**

That assumption is mistaken. Skills managed through the Skills API on the Claude Platform run in Claude's code execution sandbox, so there is nothing for you to host.

A skill is a folder of instructions, scripts, and templates that Claude loads only when a task calls for it. With the Skills API you upload your own skills, version them, and then attach them to any request. Anthropic says that general availability of the Skills API brought a simpler API for uploading and versioning your own skills.